Running on a cloud platform, or serving end users who have no way to direct or prompt the model, puts a Claude Platform vendor on a different route from the usual one in which customers apply to Anthropic for zero data retention (ZDR). A further special case is the customer who asks for two things at once. ZDR for that customer goes through the end-customer application path, while the second request, Enterprise Frontier Safeguards, is handled by the separate onboarding for customers who apply to Anthropic.